**Can a customer set our cap to $49.50? Or to something huge for a big launch next hour?**

Not $49.50, because the Claude Console takes whole dollars only; $49 or $50 would work. For Linked billing (Claude Platform OAuth, beta), the spend cap limits what your app can bill that customer's Claude organization per month. A very large value is fine once your app is live, since there is no practical maximum at that point; different rules apply before the app is live. At the other end, the smallest cap is $0 USD, which refuses every request. Timing shouldn't be a problem for the launch: a change to the cap takes about a minute to apply.